The site status.claude.com publishes service status for Claude for Government, listed under the name Claude for Government. Administrators and IT staff at an agency can look there to see the state of the service. Reporting a problem is handled separately, through the agency's Anthropic representative or the **Support** link in the admin portal footer.